**Which tools come with Google Calendar in the Claude marketplace?**

The Google Calendar listing in the Claude marketplace provides nine tools:

- `create_event`
- `delete_event`
- `get_event`
- `list_calendars`
- `list_events`
- `respond_to_event`
- `search_events`
- `suggest_time`
- `update_event`

Seven of the nine names refer to events: creating, deleting, getting, listing, responding to, searching and updating them. The two that don't mention events in their names are `list_calendars` and `suggest_time`. Alongside the tools, the listing says that with Google Calendar connected, Claude can search for events, check availability, find free time slots, create and update events, respond to invitations, and help prepare for meetings.